**The `if paused.content:` guard**

`if paused.content:` protects a resuming request in Python code for Resumable Messages, a Claude API beta. `paused` is the response that stopped with a resumption token, and its `content` holds complete blocks only. When the turn paused before finishing any block, that list is empty, the append is skipped, and `messages` stays as it was. The request then differs only by the added token.

```python
# Add the complete blocks, if any
if paused.content:
    messages.append({"role": "assistant", "content": paused.content})
```